`ANTHROPIC_FOUNDRY_RESOURCE` supplies your Foundry resource name, such as `example-resource`, to the Anthropic SDK's client for Claude in Microsoft Foundry. The client reads it automatically if it is defined. It does the same with `ANTHROPIC_FOUNDRY_API_KEY`, which holds your API key, and with `ANTHROPIC_FOUNDRY_BASE_URL`, which holds a full base URL like `https://example-resource.services.ai.azure.com/anthropic/`. The base URL variable is an alternative to the resource name in every SDK except C#.